# Code review: managed settings for mutual TLS in Claude Desktop on 3P

**Context.** The gateway behind our Claude Desktop on third-party (3P) deployment requires a TLS client certificate (mutual TLS, or mTLS). Each device needs the certificate twice: in the operating system's certificate store for the app's own requests, such as **Test connection**, and as PEM files for sessions, which run on Claude Code and read files. This change covers the files, on a Mac with no earlier Claude Code managed settings.

**Submitted** `/Library/Application Support/ClaudeCode/managed-settings.json`:

```json
{
  "env": {
    "CLAUDE_CODE_CLIENT_CERT": "client-cert.pem",
    "CLAUDE_CODE_CLIENT_KEY": "client-key.pem"
  }
}
```

**Comment 1.** Both values must be absolute paths. They apply to every user of the device.

**Comment 2.** These are the device's first managed settings, so include `parentSettingsBehavior`. Otherwise they can replace Claude Desktop's policy, including the sandbox. On a device that already has settings, leave that key as it is.

**Revised:**

```json
{
  "env": {
    "CLAUDE_CODE_CLIENT_CERT": "/path/to/client-cert.pem",
    "CLAUDE_CODE_CLIENT_KEY": "/path/to/client-key.pem"
  },
  "parentSettingsBehavior": "merge"
}
```

**Comment 3.** If the private key is encrypted, also set `CLAUDE_CODE_CLIENT_KEY_PASSPHRASE`. The passphrase sits in the settings as plain text, which the device's users can read.

**Comment 4.** The plan copies one certificate to every laptop. Give each device its own instead, because commands in a Code session may be able to read the files. Restrict read access to the users who run Claude Desktop on that device. Where the key can't be exported from the keychain, issue a separate certificate as files.